**The `project_id` path parameter**

`project_id` is the only path parameter of `GET /v1/compliance/apps/projects/{project_id}`, the "Get project details" endpoint of the Claude Compliance API. It is a string, and it selects the project whose details come back. Its value is the project ID in the form that the Compliance API's projects list endpoint returns, for example `claude_proj_abc123`.

```
GET /v1/compliance/apps/projects/claude_proj_abc123
```